`eval_extraction.py` is the script that runs the knowledge graph extraction evaluation in Anthropic's claude-cookbooks repository. All commands are issued from the repository root. Setup has two steps: install the dependencies, then copy the example environment file to `.env` and edit the copy to add `ANTHROPIC_API_KEY`.

```bash
uv sync --all-extras
cp .env.example .env  # then edit .env to add ANTHROPIC_API_KEY
```

Once that is done, the script is started with `uv run`:

```bash
uv run python capabilities/knowledge_graph/evaluation/eval_extraction.py
```